**Logs, code, baseline run: a comparison of latency evidence for Claude API applications**

Three kinds of evidence show where a Claude API application spends its time. They are consulted in the order of the table, cheapest first.

| Order | Evidence | Billed? | What it provides |
|---|---|---|---|
| 1 | The application's timing logs | No | Real numbers from per-call timestamps and `usage` objects, totaled per task |
| 2 | The application's code | No | Structural facts that no log shows |
| 3 | A timed baseline run | Yes | Timings of the current setup, taken once the spend is approved |

**Logs.** Existing logs describe calls that already happened, so reading them adds nothing to the API bill. The useful unit is the task, so the per-call records are aggregated to that level.

**Code.** Two parts matter: the code that builds requests and the agent loop, which is the code that calls the model repeatedly until a task is finished. Some facts about latency can be found nowhere else, including what each call sends and whether that content is cached. The same reading answers four more questions:

- How many model calls does one task make?
- What happens between those calls?
- What does the model write, counting its thinking as part of that output?
- What is on the user's screen in the meantime?

**Baseline run.** This is the only one of the three that spends API money, which is why it comes last and waits for an explicit yes from whoever is paying.

**When timing has to be added.** New timing code goes into the runner of the project's eval, the test that checks answer quality. Where the application has no logging of its own, the timing code sits behind a flag.